Inference hooks in Claude Enterprise connect Claude to the data security tools an organization already uses. Through them, the organization's data loss prevention (DLP) and security policies can apply to prompts and tool calls as people work. Hooks work with security vendors, and the team keeps the policies it has already written and applies them to Claude. Admins manage inference hooks in Organization settings.